A session called something like `myhost-graceful-unicorn` has an auto-generated name from a Claude Code Remote Control server, the process that makes sessions on your machine reachable from other devices. The first part is your machine's hostname, the default prefix used when you haven't named the session. To swap in a different prefix, set `CLAUDE_REMOTE_CONTROL_SESSION_NAME_PREFIX` or pass the matching flag:

```bash
claude remote-control --remote-control-session-name-prefix <prefix>
```

For a title of your own choosing in the claude.ai/code session list, pass `--name "My Project"` after `remote-control`.